A staffing firm already uses added safeguards for its Claude traffic on Amazon Bedrock. It is now building a nurse-scheduling product that will handle patient information, and an engineer is ready to switch on the health-data setting.

That setting is HIPAA readiness, and it requires a Business Associate Agreement (BAA) with Anthropic. The BAA has a side effect for Enterprise Frontier Safeguards (EFS), which is in beta. With a BAA in place, EFS is not currently available on Amazon Bedrock or on Claude Models on Google Cloud (Google managed). Since the firm already runs EFS on Bedrock, the next step is to ask its Anthropic account team before turning HIPAA readiness on. A company using EFS on the Google-managed offering should do the same.